**Q: We want a fresh encryption key for our EFS platform project. My plan is to create the new one, switch over and disable the old one the same afternoon. Any problem?**

The last part is the problem. On Claude Models on Google Cloud (Google managed), a platform using Enterprise Frontier Safeguards (EFS, in beta) replaces its key by creating another key and saving it the same way a new bucket is saved. That much of your plan is right.

The old key has to keep working until it expires, because Anthropic still needs it for the data already stored. Drop the same-day disable from the plan and leave the old key in working order after the new one is saved.